Two things changed in one request of a podcast research assistant: the app shortened an old transcript excerpt in the history, and it moved the chat from Claude Fable 5.1 to Claude Opus 5. Its developer wants to know which change the Claude API considers first.

Preserved thinking tests a replayed `thinking` block (a model's earlier reasoning, sent back in the history) in a fixed order:

1. **Model check:** can the model now reading the block read blocks from the model that produced it?
2. **Prefix check:** is the conversation before the block unchanged?

The prefix check comes only after the model check. Claude Opus 5 cannot read Claude Fable 5.1's blocks, so the API leaves them out of that call. As of 2026-09-03, such a downgrade combined with an edit returns 200 whether `prefix_mismatch_behavior` is `"error"` or `"drop_block"`.